**I already use `workspaces().members()` in the Anthropic Rust SDK. Can I manage people in an RBAC group the same way, including looking up or updating one member?**

Only partly. Membership of an RBAC (role-based access control) group is handled by `client.organization().rbac_groups().members()`, which has three methods:

- `list(MemberListParams)` calls `GET /v1/organizations/rbac_groups/{rbac_group_id}/members` and returns `Page<RbacGroupMember>`.
- `add(MemberAddParams)` sends `POST` to that same path and returns `RbacGroupMember`.
- `remove(MemberRemoveParams)` calls `DELETE /v1/organizations/rbac_groups/{rbac_group_id}/members/{user_id}` and returns `DeletedRbacGroupMember`.

Unlike `client.organization().workspaces().members()`, the group resource has no `retrieve` or `update` method. The result of `remove` differs as well: the workspace version returns `MemberRemoveResponse`, while the group version returns `DeletedRbacGroupMember`. Each type listed is what awaiting the call gives you.